**Testing your own computer use settings on Claude Sonnet 5**

Computer use on Claude Sonnet 5, the capability for performing tasks on a computer from images, comes with suggested resolutions: 1080p for a balance of performance and cost, and 720p or 1366×768 for lower cost. Developers are still advised to run their own tests, because the ideal settings depend on the use case. Effort, the parameter that trades intelligence against token spend, is also worth varying, since different effort settings can help tune the model's behavior.